# Annotated Request: Each Choice in a Web Fetch Call (Messages API, Python SDK)

```python
import anthropic

client = anthropic.Anthropic()

response = client.messages.create(
    model="claude-sonnet-5-6",
    max_tokens=4096,
    messages=[
        {
            "role": "user",
            "content": "Read https://example.com/annual-report and list the revenue figures.",
        }
    ],
    tools=[{"type": "web_fetch_20260318", "name": "web_fetch"}],
)
print(response)
```

**`tools`.** This entry enables web fetch, the tool that retrieves webpages and PDFs, on the Messages API. Managed Agents work differently: web fetch is already on in the agent toolset, without `max_uses`, `citations` or `cache_control`.

**`type`.** `web_fetch_20260318` is the latest version. It supports dynamic filtering and adds response inclusion control for agentic workflows. The other available values are `web_fetch_20260309` (dynamic filtering and cache bypass), `web_fetch_20260209` (dynamic filtering only) and `web_fetch_20250910` (basic fetch).

**Why filtering suits this prompt.** Only a few figures are wanted from a long report. With dynamic filtering, Claude can write and run code that drops the irrelevant content before it reaches the context window, which reduces token use. It needs a Claude 4.6 or later model or Claude Mythos Preview.

**`model`.** Web fetch also supports `claude-sonnet-5-5`, `claude-sonnet-5`, `claude-sonnet-4-6`, `claude-haiku-5-5` and `claude-haiku-4-5-20251001`. Among Opus models it supports `claude-opus-5-6`, `claude-opus-5-5`, `claude-opus-5`, `claude-opus-4-8`, `claude-opus-4-7`, `claude-opus-4-6` and `claude-opus-4-5-20251101`.

**A field left out.** Adding `"allowed_callers": ["direct"]` to the tool turns dynamic filtering off. That matters for Zero Data Retention (ZDR): web fetch is eligible, with restrictions for Covered Models, but filtering makes `web_fetch_20260209` and later versions ineligible for Legacy ZDR or EFS ZDR by default.